**Common `error_code` values of the code execution tool**

The `error_code` field in a Claude API code execution tool error has four values that either sub-tool can return, whether the call went to `bash_code_execution` (shell commands) or `text_editor_code_execution` (file operations).

| Error code | Meaning |
| --- | --- |
| `unavailable` | The tool is temporarily unavailable |
| `execution_time_exceeded` | The tool call exceeded the maximum execution time |
| `invalid_tool_input` | Invalid parameters were provided to the tool |
| `too_many_requests` | The rate limit for tool usage was exceeded |